**The saved chat ends mid-thought and won't load again**

*A hard question used up my `max_tokens` before Claude wrote any answer. I stored the partial reply, and sending the history back to the Claude API now fails. Is the conversation lost?*

```text
messages.{i}: The final block in an assistant message cannot be `thinking`.
```

It's recoverable. The request ends with an assistant message whose last block is thinking, which often happens after a cut-off response, and the API returns a 400 for that.

You have two repairs. Add a `user` message after the partial reply so that the request no longer ends on it. Or remove the cut-off message and send the request again with a higher `max_tokens`. That limit covers thinking and text together, so a size that fits only the answer is often too small.